# Effort on Claude Fable 5 and Claude Fable 5.1

Effort, set through `output_config.effort` in the Claude Messages API, determines how many tokens Claude spends on a response. Claude Fable 5 and Claude Fable 5.1 share a default of `high`, and for both that default is the recommended place to begin.

## Moving up

Claude Fable 5 treats effort as the primary way to balance intelligence, latency, and cost. Its most capability-sensitive workloads belong at `xhigh`. Claude Fable 5.1, which supports all five levels, names two upper steps: `xhigh` or `max`, for the agentic and coding work that depends most on capability.

## Moving down

Routine work suits `medium` or `low` on either model. For Claude Fable 5.1 that includes latency-sensitive work, with one condition: your evals should first show that quality holds. For Claude Fable 5, two signals point to a reduction. One is a task that completes but takes longer than it needs to, and the other is a wish for a quicker, more interactive working style. Its lower settings still perform well and often exceed what prior models achieved at `xhigh`.

## Leaving room for output

`max_tokens` is a hard cap on thinking and response text combined. Make it large at `high` and above on Claude Fable 5.1, and at `high` and `xhigh` on Claude Fable 5. Since `high` is the default, a request with no effort value needs that room as well.

## Changing level within a conversation

Claude Fable 5.1 accepts a per-message `output_config`, which alters effort mid-conversation and leaves the prompt cache intact. Claude Opus 5.5 offers the same capability, and Claude Opus 5 offers it on supported platforms.